The integration-management skill, from the corporate-legal plugin in Anthropic's claude-for-legal repository, ends its `--init` run with a summary. It shows the close date, the Required Consents deadline, the rep survival expiry, and counts of workplan items, Required Consents (from the purchase agreement schedule) and Desired Consents (from diligence, with no purchase agreement deadline). Contracts have not been imported at this stage, so the summary points to this command next, followed by `--report`:

```
/corporate-legal:integration-management --contracts
```